**I store both an agent ID and a session ID and keep second-guessing which call wants which. Is there a rule for Claude Managed Agents in Java?**

Follow the path after `client.beta()`. Calls that manage the agent's lifecycle hang off `client.beta().agents()` and want the agent ID: `update`, `versions().list` and `archive`. Sending a message hangs off `client.beta().sessions().events()` and wants the session ID.

```java
// agent ID
client.beta().agents().versions().list(agent.id());
client.beta().agents().archive(agent.id());

// session ID
client.beta().sessions().events().send(session.id(), EventSendParams.builder()
    .addEvent(BetaManagedAgentsUserMessageEventParams.builder()
        .addTextContent("Summarize the repo README")
        .build())
    .build());
```

`update` follows the same rule, taking `agent.id()` first and an `AgentUpdateParams` object second. Open the session's event stream before sending, because it delivers only events that occur after it opens.